**Q: My Claude Code plugin mixes Bash, Python and JavaScript helpers. A colleague says sorting them by language is a legitimate pattern. Is that so?**

Your colleague is right. Language-based organization is one of the script layouts in the plugin-structure skill of the plugin-dev plugin. Under `scripts/`, each programming language gets its own subdirectory. In the skill's example, `bash/` contains `build.sh` and `deploy.sh`, `python/` contains `analyze.py` and `report.py`, and `javascript/` contains `bundle.js` and `optimize.js`. The skill recommends this arrangement for multi-language scripts, for different runtime requirements, and for language-specific dependencies. It also describes flat and purpose-grouped layouts as alternatives for scripts.